`client.beta.sessions.create` in the Python SDK accepts a `budget` argument that caps the list cost of a Claude Managed Agents (beta) session. The call below takes the IDs of an existing agent and environment and sets a $1.25 USD budget. The response carries the cap at `session.budget.max_list_cost.amount`, which here is `125`, a count of cents.

```python
session = client.beta.sessions.create(
    agent=agent.id,
    environment_id=environment.id,
    budget={
        "type": "limit",
        "max_list_cost": {"amount": "125", "currency": "USD"},
    },
)
print(session.id, session.budget.max_list_cost.amount)  # sesn_01... 125
```